Removing old tool results client-side looks like a way to shorten a long commerce-agent session, but the commerce-prompt-caching skill warns that it would invalidate all later thinking blocks and break caching of the messages. The commerce-agents loops instead leave every earlier message unedited and in place, which models that sign thinking blocks require and which preserves the cache read. The session's limit is the model's context window; once a turn exceeds it, the turn finishes with the notice `reply_notice`, found in `commerce_common/turn.py`.